**`APITimeoutError` and `CallError::Timeout`**

`APITimeoutError` in the Claude API Ruby SDK signals a client timeout, meaning the SDK stopped waiting. The Rust SDK expresses the same event as `CallError::Timeout(error)`, or as `StreamError::Timeout(error)` once a stream is under way. Ruby's `APIConnectionError` includes timeouts too, so rescue the timeout class before it:

```ruby
begin
  # Claude API call
rescue Anthropic::Errors::APITimeoutError => e
  # the SDK stopped waiting
rescue Anthropic::Errors::APIConnectionError => e
  # other connection failures
end
```

Java, PHP and Go fold timeouts in with connection failures, through `AnthropicIoException`, `APIConnectionException`, and any non-`nil` `err` that isn't a `*anthropic.Error`.